Someone in Australia who has a concern about Anthropic's compliance with the Digital Industry Standard (DIS Standard) can report it. The route is a reporting link, offered to users in Australia and published in the Claude Help Center. To find it, look for the article titled "Report a Concern: Australian DIS Standard compliance".